**Errors in `sensitivityLabels` and `main.log`**

`sensitivityLabels`, the local Microsoft 365 connector's list of blocked Microsoft Purview labels, can go wrong in two ways in Claude Desktop. An invalid list keeps the connector turned off until you fix it. A list in the wrong place, or one with a misspelled field name, blocks nothing, and managed devices show no error. For either problem, `main.log` in Claude Desktop's logs directory says what is wrong.